How much of a line's activity does `estimated_spend_usd_before_discounts` account for in a Claude for Government tenant analytics export? If it covers every request, the line is marked `all_requests`. If it covers self-managed tier requests but not those in `anthropic_managed_tier_requests`, the mark is `self_managed_only`. A line that ran entirely on Anthropic-managed tiers has an empty amount and `none_all_anthropic_managed`. A line without requests shows `no_usage`. These values appear in the `spend_covers` column, present in all files from the tenant admin portal's beta **Analytics** page other than **This table**.